**The `ANTHROPIC_API_KEY` approval prompt behind a gateway**

`ANTHROPIC_API_KEY` is the variable that holds a developer's credential for an LLM gateway of the `x-api-key` kind. Claude Code can show a one-time prompt asking to approve the key stored in it, which a developer may meet when starting `claude` during rollout verification. Approve the key on the condition that it is the developer key for a gateway that reads the `x-api-key` header.